A user who connects Claude to Figma, Notion, or Atlassian through an MCP connector, meaning a Model Context Protocol link to an external service, may also want ready-made instructions for integrated workflows with that service. Those companies and others supply professionally built skills, each designed to pair with the respective connector. They are found in the Skills Directory and are known as partner skills.